A designer on an accounting-reconciliation product has sketched a custom "Use my own AI account" tile and is wondering which screen it belongs on and how it should look.

No custom design is needed. Linked billing, the Claude Platform OAuth beta that lets a customer's Claude organization pay for Claude API requests, begins at a button labeled "Link your Claude organization." Anthropic supplies its HTML, colors and logo ready to copy into your product.

Place it where customers manage billing or integrations, such as the reconciliation product's billing settings. A click goes to your back end, which sends a pushed authorization request to `auth.claude.com` and redirects the browser to the approval page. There the customer signs in to Claude if needed, selects the organization that will pay, and approves. Because the feature is in beta, its behavior can change.